**Admin API key management is limited to read, rename and status change**

Key management in Claude Platform's Admin API applies to API keys that already exist and consists of three operations. You can read a key, give it a new name, or change its status. Nothing beyond those three is supported for API keys, and creating a key in particular is done in the Claude Console.